**Claude Enterprise: what influenced GitLab's decision**

The Claude Enterprise plan won GitLab's adoption partly through Claude's advanced capabilities and human-like communication style, according to Anthropic's case study. The case study names the expanded context window, the amount of text Claude can take into account at once, as a key advantage. GitLab's Taylor McCaslin said of it: "It's a game-changer. I can have extensive conversations with Claude while maintaining the context of the entire chat."